Scheduling is the hard part for a contractor maintaining an auction house's lot-catalogue assistant: the client's top-level admin is rarely free, and the contractor must book that person's time in advance for a signer change.

Replacing the certificate authority (CA) of a server certificate you supplied for a Claude Enterprise MCP tunnel involves an Owner (Owner or Primary Owner) twice:

1. **Adding the new CA to the tunnel.** This comes after you create the CA and before you deploy certificates from it.
2. **Revoking the old CA.** Once the tool-call test passes, the Owner revokes the CA with the old fingerprint under **Certificates**.

Between the two bookings, the contractor renews the server certificate on every install, stops serving the old one and runs the test. A tunnel holds at most two CAs, so making room during preparation can need the Owner earlier too.